A regional sales director notices that her team's days disappear into two chores: composing emails and hunting for the right people to contact. She wants to hear from working sellers how much time AI tools gave back on each.

Anthropic's customer story about Apollo, the sales engagement platform that uses Claude for AI messaging, quotes two customers. On writing, Dan Vovan at FLO EV Charging said, "Apollo's email creation tool cut my writing time by 80%." On prospecting, the work of finding potential buyers, Conner Eagleton at Qualytics said, "Apollo's AI prospecting tools cut my prospecting time by almost 40%." Both numbers are the users' own reports about their work, each tied to a different Apollo tool: email creation for the 80% figure and prospecting for the almost 40% figure.